**Orchestrator + workers on Claude: which side gets the cheap model?**

The workers do. In this multimodel pattern on Claude Platform, the orchestrator is the model that delegates, and the workers are lower-cost models that take on the bulk work handed to them. If you are tagging a large archive of log files, for instance, the orchestrator parcels out the files and the workers process them. Because the high-volume part lands on the workers, most tokens are billed at the lower rate, which is the goal of pairing a lower-cost model with a frontier one. Claude Haiku 5.5, the model to consider for the lowest latency and price, counts subagent tasks among its example use cases.